Viewing a group leaves a record in the compliance activity feed of the Claude Compliance API, just as updating one does. Someone who wants to know which group was viewed can list activities with `GET /v1/compliance/activities` and read the tagged ID in `group_id`. The entries that carry this information have the type `group_viewed`, which is separate from `group_updated`, the type for group updates.